The portfolio-rebalance-review skill in Anthropic's Claude for Financial Advisors plugin sets a check that comes ahead of any sale in its draft rebalance plan. Claude is told to look at pending cash flows before a sell appears in the plan. The skill names three kinds: contributions, withdrawals and RMDs (required minimum distributions). The check belongs to Step 4, the step that produces the draft plan.